Lawyers and corporate legal professionals who want to query a Japanese legal database from inside Claude can do so through a plugin on the Claude marketplace, provided they hold a paid contract for the service. The plugin's listing refers to the database as Japan's top legal database. The connection is made by the Legal Brain Agent MCP server, and the contract needed is the paid LegalBrain エージェント (Legal Brain Agent) agreement.